**`return next(e)`: observing an event in a Claude Code mod**

`return next(e)` at the end of a mod hook passes the event `e` on unchanged, which is how a hook observes an event in Claude Code. The hook does its own work first. This JavaScript example logs every tool that Claude is about to use:

```javascript
on('tool.call', async ($, e, next) => {
  $.ui.log('Claude is about to use ' + e.tool)
  return next(e)
})
```

Before each tool runs, the transcript shows a dim line such as `my-mod: Claude is about to use Bash`. The prefix `my-mod` is the plugin's name.